**Refused at the start or stopped partway: how Claude Opus 5.6 signals size limits**

A request that is too large can end in two ways. The API can refuse it with an error, or it can accept it and report through a stop reason that the response ended at a limit. Claude Opus 5.6 does each in a different situation.

The context window is the space shared by input and output. Claude Opus 4.1 adds the input to `max_tokens` and returns a 400 error if the total exceeds the window, unless the request carries the `model-context-window-exceeded-2025-08-26` beta header. Claude Opus 5.6 accepts the request whenever the input fits. If the response then fills the window, it ends with the stop reason `model_context_window_exceeded`. Python code coming from Claude Opus 4.1 should test for it:

```python
response = client.messages.create(...)

if response.stop_reason == "model_context_window_exceeded":
    # Handle context window limit appropriately
    pass
```

The batch output cap produces an error instead. On Claude Opus 5.5, Opus 5, Opus 4.8, Opus 4.7, Opus 4.6, Sonnet 5.5 and Sonnet 5, the `output-300k-2026-03-24` beta header lets a batch request set `max_tokens` as high as 300,000. That extension isn't available on Claude Opus 5.6, where a batch value above 128,000 returns an error even with the header. The parameter is `maxTokens` in Java and PHP and `MaxTokens` in C# and Go.

The remedies differ accordingly. A full window is handled in the code that reads responses. The batch cap is handled when building requests, and a workload that needs more than 128,000 output tokens in one turn stays on its current model.